A product manager for a travel-booking assistant hears two complaints: customers stare at an empty chat window, and she worries that a rare request could run on and on. The Claude Cookbook's latency optimization guide (November 2, 2026) handles these with different levers.

For the empty window, stream the reply and show a UI while the model thinks. Both get something on screen sooner, but neither changes task time. In the Python SDK:

```python
with client.messages.stream(**request) as stream:
    for text in stream.text_stream:
        print(text, end="", flush=True)
    message = stream.get_final_message()
```

Setting `thinking = {"type": "adaptive", "display": "summarized"}` streams a readable summary of the thinking, where the default `"omitted"` shows nothing.

For runaway requests, use a turn cap (a limit on model calls per task), a last-call message just before that cap, and a timeout in code. On the guide's agent, these bounded the worst case at almost no cost.